**Runbook: moving loose memories into folders**

*When to use it.* An agent in Claude Managed Agents has left files at the top level of its memory store, the collection of text documents that persists between sessions, and you want them grouped by topic. Memory stores are in public beta (`agent-memory-2026-07-22`, set automatically by the SDK). The steps use the Python SDK and need a store that is not archived, because memories in an archived store cannot be updated.

1. **Get the ID.** An existing memory is changed with `memories.update`, which finds its target by `mem_...` ID. `memories.create` works differently: it is addressed by path and makes a new memory, so it is the wrong call for a move.

2. **Send the new path alone.** With `mem` as the memory and `store` as its store:

```python
client.beta.memory_stores.memories.update(
    mem.id,
    memory_store_id=store.id,
    path="/style/formatting.md",
)
```

No `content` argument is required for a rename or move.

3. **Combine an edit with the move if needed.** `memories.update` accepts `content` only, `path` only, or both together, so one call can relocate a file and rewrite it:

```python
client.beta.memory_stores.memories.update(
    mem.id,
    memory_store_id=store.id,
    path="/style/formatting.md",
    content="Always use tabs, not spaces.",
)
```

4. **Handle an occupied destination.** The target path has to be free. When another memory already sits there, the API answers `409` with `memory_path_conflict_error`. That is the same error that `memories.create` returns for a taken `path`, where it also includes `conflicting_memory_id`. Choose a different destination, or move the occupant elsewhere first, and repeat step 2.